**Does plan-payroll give up whenever a connector goes down?**

Not for every connector. In Anthropic's Small Business plugin, the plan-payroll skill treats the ledger as the one thing it stops for. When no ledger is reachable (MYOB, NetSuite, QuickBooks, Xero or Zoho Books, whichever the owner uses), Claude is told to stop and report what is missing by category. The reasoning is that the cash forecast is the foundation of the chain, which runs from forecasting to chasing invoices to staging payroll. A failed payment connector, or a failed mail connector (Gmail or M365), is handled more lightly: Claude names the one that failed and continues with the rest.